**Q: My understanding is that the Zyte Web Data plugin for Claude Code only writes scraper code, and that planning, testing and deployment are left to me. Is that right?**

No. According to its Claude marketplace listing, Zyte Web Data provides an end-to-end web scraping workflow powered by the Zyte API, and code generation is only one part of it. The workflow runs from schema definition, where the fields to extract are decided, and site exploration, where the target website is examined, through to code generation, testing and deployment. Testing takes the form of pytest test suites and automated test crawls. For deployment, finished Scrapy spiders can be sent to Scrapy Cloud with the `/scrape-deploy` command.